# Claude Tag in Slack Connect channels

A Slack Connect channel is a channel that your Slack workspace shares with another company. Claude Tag, the Claude app that answers in Slack, has no separate switch for these channels. It reads the setting that also governs channels with guests, **How should Claude work in channels with guests**.

| Value | What Claude does in a Slack Connect channel |
| - | - |
| **Restrict** (default) | Doesn't answer, and posts no notice when mentioned |
| **Channel only** | Answers with channel-only access |
| **Full access** | Answers with the same channel-only access |

The last two rows match because access in a Slack Connect channel has a ceiling. Choosing **Full access** can't raise Claude above channel-only access there.

## What channel-only access means here

Claude follows the instructions written for the channel itself. Connections, repositories and instructions from the workspace or from the **Slack** page under **Claude's access > Channels** don't carry over. An environment set on the scope (the **Slack** page, a workspace or a channel) is ignored too, and the session runs on the standard environment.

Several abilities are also unavailable in a Slack Connect channel. Claude doesn't:

* search your workspace
* look up people or channels
* read other channels
* publish artifacts, the web pages hosted on claude.ai
* set up routines

The limit on routines reaches backward as well. A routine that was set up in the channel before the channel was shared doesn't run there.